When one colleague creates the AWS KMS key and another adds it in the Claude Console on Claude Platform on AWS, the item to hand over is the key's own ARN. An alias ARN will be refused by Anthropic, even though naming the key something like `anthropic-cmek` is allowed, and a multi-Region key will be refused as well. To find the right value for this CMEK (customer-managed encryption keys) key, open it under **Customer managed keys** in the KMS console, or read `KeyMetadata.Arn` from the output of `aws kms create-key`.